**Q: We have our own provisioning pipeline and would rather not depend on the bundled setup command. Can we create and manage MCP tunnels over HTTP ourselves, and how do we authenticate?**

Yes. MCP Tunnels, the private beta that connects Claude to MCP servers in a private network, has a Tunnels API that you can call directly for custom provisioning workflows. Every request requires three headers: a bearer token in `Authorization`, the API version `2023-06-01`, and the beta header value `mcp-tunnels-2026-02-24`. Listing tunnels shows all three in use:

```shell
curl https://api.anthropic.com/v1/tunnels \
  -H "Authorization: Bearer $API_TOKEN" \
  -H "anthropic-version: 2023-06-01" \
  -H "anthropic-beta: mcp-tunnels-2026-02-24"
```

The same headers apply to creating and archiving tunnels, managing CA certificates, and revealing or rotating the tunnel token.